Someone on the team behind a chemistry homework helper will handle the safety-related messages exchanged with Anthropic. The developer preparing that person's onboarding notes wonders whether those records also contain the students' questions and Claude's answers.

They don't. In Enterprise Frontier Safeguards (EFS), which is in beta, these records are called Safety Correspondence. The category consists of three things: Safety Cases, Safety Notices, and your Safety Case Responses. It never contains prompts and responses. Your team is the one that reviews the Safety Cases, following the guide "Review Safety Cases."

Safety Correspondence is one of three categories that can go into customer-owned storage, a bucket in your own cloud account. In the onboarding notes, the developer adds that a readable prompt and response is found in a different category, the Transcript.